Ibrahim, a video editor, wants Claude to work with project folders stored on his workstation. A colleague told him to look under Extensions in the settings of Claude Desktop, but his screen does not match the colleague's description.

What he needs is a desktop extension, a connection that runs locally and suits tools and files on his own computer. The installation path depends on which Settings layout his app shows. In the current layout, he opens Claude Desktop, goes to Settings, then Desktop app, and selects "Manage" next to Extensions. In the older Settings layout, the path is shorter: Settings → Extensions. The two layouts may well account for the mismatch between his screen and his colleague's directions.

Once installed, a desktop extension is available only in Claude Desktop and Claude Code, not in Claude on the web or on mobile.